A small business owner has no way to debug a clever integration when it breaks months after setup, so Claude is told to pick the dull, dependable route when linking an outside tool. The routes come in a fixed order: a ready-made Claude connector or MCP server first, Zapier second, a file exported on a schedule third, and a workaround that depends on the vendor's on-screen interface last. This four-path ranking is set out in build-connector, a skill in Anthropic's Small Business plugin (repository anthropics/knowledge-work-plugins).